**`token_endpoint`, `client_id`, `scope` and `refresh_token` (Claude Managed Agents, Ruby)**

These four keys are token-refresh settings of an `mcp_oauth` credential in a Claude Managed Agents vault. None of them sits at the top level of `auth`; they belong to a `refresh` hash one level down. For a Slack credential written in Ruby, the endpoint is Slack's `oauth.v2.access` URL, and the scope is a single string with a space between `channels:read` and `chat:write`.

```ruby
auth = {
  type: "mcp_oauth",
  mcp_server_url: "https://mcp.slack.com/mcp",
  access_token: "xoxp-...",
  expires_at: "2026-04-15T00:00:00Z",
  refresh: {
    token_endpoint: "https://slack.com/api/oauth.v2.access",
    client_id: "1234567890.0987654321",
    scope: "channels:read chat:write",
    refresh_token: "xoxe-1-...",
    token_endpoint_auth: {type: "client_secret_post", client_secret: "abc123..."}
  }
}
```